**Q: We have a Steering Committee whose membership is still being settled. A colleague told me the FDA/NIH template in the clinical-trial-protocol skill lets us describe the committee without naming its members. Is she right?**

She is. Section 10.1.5, "Key Roles and Study Governance", of `FDA-Clinical-Protocol-Template.md` (anthropics/healthcare) asks for a brief description of any study leadership committees and their roles, and notes that listing specific members is not necessary. Its examples are a Steering Committee, an Executive Committee and a Subcommittee. You should also describe country-specific administrative requirements or functions that materially affect the conduct of the study. The list of study team roles and responsibilities, covering those involved in conducting, managing or overseeing the trial, belongs in the study document that the template calls the MOP.